An online bookshop enriches its catalogue by having Claude look up each author's recent releases. A trial of fifty titles finished quickly through the Message Batches API. The full run of forty thousand titles, each needing web lookups, is taking longer than the developer extrapolated from the trial.

Throttling is a likely cause. To protect shared capacity, the Message Batches API throttles web search requests for each organization. Large batches in which Claude calls the web search tool many times might therefore take longer to complete.

The developer should plan the catalogue job with extra time. The organization's web search rate limit appears on the Rate limits page in the Claude Console, at platform.claude.com/spending/rate-limits. If that limit is too low for the bookshop's volume, the same page is the place to contact sales and request a higher one.